Wen administers the PostgreSQL database behind a Claude apps gateway and has drafted a scheduled job to delete old audit and spending rows. A colleague in finance worries that the job will remove the figures she needs to compare this month with the same month last year.

The gateway already sweeps both kinds of rows, under two optional fields in the `admin` block of `gateway.yaml`. `audit_retention_days` defaults to `365`, and `admin_audit` rows older than that are swept. `spend_retention_months` defaults to `13`, and older `spend` counter rows are swept.

```yaml
admin:
  audit_retention_days: 365
  spend_retention_months: 13
```

Those are the default values written out. Thirteen months was chosen to keep a full year plus the current partial month, which supports year-over-year reporting. Wen can drop the job and change either number if the team wants a different window; the two fields use different units, days and months.